**Q: Papermark certifications?**

Papermark's listing in the Claude marketplace names two: it states that Papermark is SOC 2 Type II and ISO 27001 certified. That is the listing's own claim about Papermark, the product behind the plugin that lets you manage data rooms and tracked documents from Claude. The statement appears in the same sentence that says Papermark is built for private equity, finance teams, venture capital and founders.